**A teammate set up our Claude Managed Agents review job with a GitHub repo, and I've inherited it. I need to point it at a different branch and rotate the token. Which fields control what?**

Look at the `github_repository` entry in the `resources` array of the `POST /v1/sessions` body (beta `managed-agents-2026-04-01`):

```json
{
  "type": "github_repository",
  "url": "https://github.com/owner/repo",
  "mount_path": "/workspace/repo",
  "authorization_token": "ghp_...",
  "checkout": { "type": "branch", "name": "feature-branch" }
}
```

The branch is chosen by `checkout`, an object with `"type": "branch"` and the branch in `name`, so replace `feature-branch` there. The GitHub token goes in `authorization_token`, shown here as `ghp_...`. The remaining field, `mount_path`, is the path where the repository is mounted, `/workspace/repo` in this example.